`group_created` and `group_deleted` are Claude Compliance API activity types returned by `GET /v1/compliance/activities`. The first records that a group was created and the second that a group was deleted. Both cover actions taken by an RBAC (role-based access control) admin and changes made through SCIM provisioning. Their fields differ: `group_created` has a required `group_id`, the tagged ID of the new group, and a required `group_name`. `group_deleted` has only the tagged `group_id` of the deleted group and defines no `group_name` field.